**My report shows a train score and a test score for every round of tuning my Claude app. Which one do I give my manager?**

Give the test score. Hill-climbing a Claude-powered app means looping against a fixed eval: run it, read failures, change something, run again. The default setup divides the cases in two. Train holds the cases whose transcripts the analyzer, the step that proposes changes, reads each round. Test is everything else. Both get scored every round, but the analyzer never opens a test transcript.

Since the analyzer fixes the specific cases it sees, train gains describe the process and not the result. The test score picks the winning round and serves as the headline, best stated as the change from your starting point.